# Design note: the checks behind `/terminal-setup` on Zed

Claude Code's `/terminal-setup` command adds one keybinding block to Zed's `keymap.json`. The block binds `shift-enter` in the `Terminal` context:

```json
{ "context": "Terminal", "bindings": { "shift-enter": ["terminal::SendText", "\u001b\r"] } }
```

Several conditions stop the edit, and in each one the existing keymap survives untouched while the message hands you this block to add to the keymap array yourself.

**Access.** A file that can't be read, for example because of its permissions, yields `Couldn't read your Zed keymap, so it was left unchanged.` A `keymap.json` that links to another file yields `Your Zed keymap is a symbolic link, so it was left unchanged.`

**Backup.** Claude Code copies the keymap to a `.bak` file in the same place. If that copy fails, it modifies nothing and says `Couldn't back up your Zed keymap; not modifying it.`

**Verification.** The merged result has to verify as a valid keymap that carries the new binding. A result that fails is thrown away instead of written, with the line `Couldn't update your Zed keymap, so it was left unchanged.` One known trigger is a keybinding block that has a duplicated key.

**Earlier behavior.** Versions before v2.1.247 handled one kind of failure destructively. When a Zed keymap used `//` comments or trailing commas, the command couldn't parse it, replaced the whole file with nothing but its own binding, and still reported the binding as installed. If an earlier version replaced your keymap this way, restore it from the `.bak` backup file.